Claude Opus 5.6 and Claude Fable models became available to iOS and macOS apps that use App Attest on January 5, 2027. These models come with a condition: they require 30-day data retention. Because of that requirement, a developer whose app calls one of them should review the app's privacy details in the App Store.